The `google_cloud` extra of the Python `anthropic` package supplies what `AnthropicGoogleCloud` needs. That class is the beta Python client for Claude Models on Google Cloud (Anthropic managed).

```bash
pip install -U "anthropic[google_cloud]"
```

```python
from anthropic import AnthropicGoogleCloud

client = AnthropicGoogleCloud()
```

From there, `client` is used the way the standard `Anthropic()` client is, with calls such as `client.messages.create(...)` and `client.beta.sessions.*`. The platform has feature limits, so availability has to be checked per feature.